**Q: I want to check an unfamiliar third-party dependency with the Claude Security plugin for Claude Code. It isolates whatever it scans, so that's safe, right?**

A: No, the plugin adds no isolation of its own. Scans and fixes both run in your Claude Code session under your permissions, and the directory's `.git/config`, its `.claude/` settings and hooks, and its `CLAUDE.md` apply exactly as they would in any other session. That arrangement suits code you control, where the question is which bugs the code contains. For a repository you don't trust, such as a third-party dependency or an unfamiliar repository, Anthropic suggests running the whole session inside sandbox-runtime (github.com/anthropic-experimental/sandbox-runtime).